**`thinking.block_binding` is listed as changeable when resuming a Claude turn. Why did changing it get me `resumption_request_changed`?**

Being on the changeable list doesn't make every change safe. In Resumable Messages (beta, header `resumption-2026-10-08`), a change to a field such as `thinking.block_binding` can alter the blocks that Claude sees. The resuming request returns `resumption_request_changed` when two conditions both hold:

1. The change does alter the blocks that Claude sees.
2. The resumption token, which the earlier response returned for continuing the turn, is from a stop at `max_tokens` or at the server timeout.

Look at why the previous response stopped. If it was `max_tokens` or `server_timeout`, leaving `thinking.block_binding` at its earlier value avoids this cause of the error.